Why did the scouting assistant pull a second player's statistics after reading the first? Its developer, who builds tools for amateur football coaches, logs only tool names and final text, so the reason for each step is missing.

Claude's reasoning between tool calls, called interleaved thinking, can be read on the Messages API. The developer sets `display` to `"summarized"` in the `thinking` parameter and reads the thinking blocks in every response of the loop. In Python with Claude Opus 5.6:

```python
response = client.messages.create(
    model="claude-opus-5-6",
    max_tokens=16000,
    thinking={"type": "adaptive", "display": "summarized"},
    tools=tools,
    messages=messages,
)

for block in response.content:
    if block.type == "thinking" and block.thinking:
        print(f"Thinking: {block.thinking}")
```

Here `tools` and `messages` are the app's own. When a request returns a tool result, the response can start with thinking about that result. Not every response does, since adaptive thinking leaves it to Claude to determine when more thought is needed.